Access, retention and visibility are the three things an admin handles for the web pages that Claude Code creates from its sessions. An organization toggle and role-based scoping govern access, retention policies set by the admin cover retention, and the Compliance API supplies visibility. Anthropic listed these controls on June 18, 2026, when it announced the beta of the pages, which it calls artifacts, for Team and Enterprise organizations.